An inverted item, in Claude Platform's eval health checklist, is a case in an evaluation suite (an eval) on which a clearly weaker variant outscores a clearly stronger one. The checklist uses these items as a smoke test, a quick signal that something may be broken. A bug in the case or in the grader explains such a result far more often than a real inversion does, so inverted items are good places to look closely.